Every night a finance team's reporting job saves a revenue chart as `chart.png` on the server's disk. The developer wants Claude to write a short commentary on it, but the picture has no web address and exists only as a local file.

For that case the Anthropic C# SDK takes the image inline. The program reads the file's bytes with `File.ReadAllBytes`, turns them into a base64 string with `Convert.ToBase64String`, and wraps the string in a `Base64ImageSource`. That object also states the format through `MediaType`, which is `MediaType.ImagePng` for a PNG.

```csharp
string imageData = Convert.ToBase64String(File.ReadAllBytes("chart.png"));

var content = new List<ContentBlockParam>
{
    new ImageBlockParam { Source = new Base64ImageSource { Data = imageData, MediaType = MediaType.ImagePng } },
    new TextBlockParam { Text = "Summarize the revenue trend." },
};
```

The list becomes the `Content` of a `UserMessageParam`. The calls need `using System;` and `using System.IO;` alongside `Anthropic.Models.Messages`.